Owen consults for several .NET shops, each pinned to a different old version of the same Claude library. Clients keep asking which agent capabilities their version includes, so he wants a timeline.

For Claude Managed Agents (CMA), the Anthropic C# SDK's Anthropic.Bedrock package added support in stages:

- Version 0.3.0 (2026-04-08) added Claude Managed Agents.
- Version 0.6.0 (2026-04-23) added CMA Memory as a public beta.
- Version 0.8.0 (2026-05-06) added Managed Agents multiagents and outcomes, webhooks and vault validation.
- Version 0.10.0 (2026-06-09) added Managed Agents deployments and environment variable credentials.

A client on 0.7.0 therefore has the memory beta but must upgrade to 0.8.0 for webhooks and to 0.10.0 for deployments. Support for Claude Managed Agents on Amazon Bedrock was a separate addition that arrived in version 1.1.0 on 2026-12-01.